Behind `async_tools_unsupported`, the 400 error code on a Claude Managed Agents session create, can be a model that the session would never use. When async tools are requested, the API checks the main agent's model after applying any overrides, and also the model of every predefined agent that the main agent lists, including one that the session never starts. The advisor's model is exempt from this check.